**Four common misconceptions about Claude profiles**

Claude profiles, in beta on Ultra plans, are pages tied to a public @username where people share artifacts they've made. Adding artifacts is available on Ultra plans.

**"My artifact is on my profile, so it's on Explore."** It isn't. Putting an artifact on a profile doesn't list it on Explore. Anthropic may feature it there.

**"Data that the page doesn't display is hidden."** For an artifact that saves data, such as tasks in a tracker, anyone signed in to Claude can see the shared data, and that may include data the page doesn't show. They see its current state, so review it before you add the artifact and whenever you save more. There are two limits: people who aren't signed in don't see the data, and a copy that someone makes begins with no saved data.

**"Removing an artifact from my profile breaks its link."** Choosing "Remove from profile" in the artifact's three-dot menu on your profile takes it off the page, but the link still opens the artifact. Making the artifact private is what stops the link from working.

**"Writing 'parody' in my bio is enough."** A parody or fan profile has to say what it is in two places, the name and the bio. The username has its own condition: it can't be just the name of the person or brand that the profile is about.